Lena wrote a small bot that posts "project moved from A to B" whenever a Claude Security scan project gets a new owner. One afternoon it crashed with a missing-key error on the "from" half of the message.

The bot reads `claude_security_scan_project_ownership_transferred` activities from the Claude Compliance API endpoint `GET /v1/compliance/activities`. On that activity, `previous_owner_id` names the person who owned the scan project before the transfer, in a form like "user_...". The field is optional, and it is absent when the scan project had no owner before the transfer. Its type also allows `null`.

By contrast, `new_owner_id` is required. Lena changes the bot to check for `previous_owner_id` first. When it has a value, the bot prints both people. When it doesn't, the bot posts only the project's `scan_project_id` and its new owner.